**Decision guide: fixing a rejected `thinking` setting on the Claude API**

Some errors point at the `thinking` field of the request. Match the message to a case below.

**Does the error say `adaptive thinking is not supported on this model`?** Adaptive thinking is the mode in which Claude skips thinking on requests it can answer directly. The chosen model lacks it and offers only extended thinking, which is deprecated. Switch to a model with adaptive thinking, or stay on extended thinking until the switch is made. To learn which thinking type values a model takes, query the Models API and read `capabilities.thinking.types`.

**Does it say `thinking.adaptive.budget_tokens: Extra inputs are not permitted`?** The request pairs adaptive thinking with a token budget, and that mode has none. Delete `budget_tokens` and set effort in its place.

**Does it say `thinking.{type}.display: Input should be 'summarized', 'omitted'`?** The `display` setting controls what thinking blocks show. Either its value is unknown, or it is `"updates"` without the matching beta. Choose by need:

| Need | `display` value | Beta to send |
|---|---|---|
| Progress updates | `"updates"` | `thinking-display-updates-2026-08-18` |
| Thinking titles | `"titles"` | `thinking-display-titles-2026-12-01` |

Otherwise, send one of the two values listed in the error, `"summarized"` or `"omitted"`.

**Is the cause still unclear?** Contact support with the complete error message and the `request-id` header from the failing response.